A paused dynamic workflow run in a Claude Managed Agents (beta) multiagent session is in the state called `idle`, and the event that reports it is `workflow_run.status_idle`. Two limits matter to code that watches for pauses. First, the event never explains the cause, so a pause at the session budget isn't labelled as such. Second, the event might be missing when the pause comes after an interrupt, so its absence doesn't prove that the run is still executing.